**Giving Claude Desktop's SSH policy check a rule to look for**

To test whether an SSH host applies an organization's policy, Claude Desktop 3.6556.1 or later compares the deny and ask rules it sent with the rules that Claude Code on the host lists as managed policy. Several kinds of configuration create such rules. Marking a folder read-only is one. Blocking a managed MCP server's tool or requiring a prompt for it, with `blocked` or `ask` in its `toolPolicy`, is another. A scoped entry like `Bash(curl *)` in `disabledBuiltinTools` yields a rule too, and so does any `builtinToolPolicy` entry that isn't `allow`.